Tomás, a site reliability engineer, wrote a small script that asks the Claude API which workspaces are attached to each of his company's telemetry destinations. For one destination, `data` always comes back as an empty array, and he starts hunting for a bug in his code.

His script may be fine. The List Telemetry Destination Workspaces endpoint, `GET /v1/organizations/telemetry_destinations/{destination_id}/workspaces` in the beta organization API, returns the entries of a destination's workspace list. A destination whose `workspaces.type` is `all` does not have such a list at all, so the endpoint gives an empty page for it. Before treating an empty result as an error, Tomás should check whether that destination's `workspaces.type` is `all`. In that case the empty page is the expected answer.